A first draft of Ingrid's login server, which guards a veterinary clinic's Model Context Protocol (MCP) server, downloads each app's description from the address the app supplies and then trusts whatever arrives. She wants to know what she is obliged to check.

Those descriptions are Client ID Metadata Documents: JSON files whose HTTPS URL acts as the client's `client_id`. Under MCP authorization (version 2026-07-28), an authorization server that supports them has three mandatory checks. It MUST validate that:

1. The fetched document's `client_id` matches the URL exactly.
2. Redirect URIs presented in an authorization request are among those in the metadata document.
3. The document is valid JSON and contains the required fields, which are at least `client_id`, `client_name` and `redirect_uris`.

Ingrid adds all three before the consent page appears. When validation fails, her server returns `error=invalid_client` or `invalid_request`.